Kensho Technologies, LLC holds the copyright on the S&P Global plugin, a partner-built plugin in Anthropic's anthropics/financial-services GitHub repository. The notice in the plugin's README reads "Copyright 2026-present Kensho Technologies, LLC." The README also defines the open end of that range: the present date is determined by the timestamp of the most recent commit in the repository.